**What sections does an MCP SEP need, and in what order? Is there a length for the summary?**

Start from `seps/TEMPLATE.md` in the modelcontextprotocol/modelcontextprotocol repository. It lays out a Model Context Protocol (MCP) Specification Enhancement Proposal (SEP) as a preamble followed by seven sections:

1. Abstract
2. Motivation
3. Specification
4. Rationale
5. Backward Compatibility
6. Security Implications
7. Reference Implementation

The summary you're asking about is the Abstract, which runs about 200 words. Two sections have conditions worth knowing up front. Backward Compatibility is mandatory whenever the SEP introduces an incompatibility, and Security Implications are stated explicitly, including when there are none.